Stored `page` cursors for `GET /v1/compliance/apps/sessions/local/{session_id}/messages` have a time limit in the Claude Platform Compliance API. This endpoint returns the messages of a local session, meaning one that runs on a user's machine. The clock starts when the walk (one pass through the pages) begins, and the cursors expire 24 hours later. Once that happens, the only fix is a new walk without a `page` parameter. The new walk applies the retention boundary in effect at its start, so messages that aged out of the retention period in between are no longer returned.